Before a platform team deploys the tunnel stack, the software that runs a Claude Enterprise MCP tunnel on Kubernetes or a Linux host, a network administrator might ask for three things: a list of hostnames, the ports involved, and the settings to use with a forward proxy. All three answers sit in one place. Together, hostnames, ports, and forward proxy settings make up what the tunnel's network requirements cover.